**There's a sizable row with `api_key_id: null` in my Claude Console organization's per-key breakdown. Data bug, or real traffic?**

It's real traffic that didn't use an API key. The Usage and Cost Analytics API (beta) reports `api_key_id: null` for such requests. Examples include requests made from the Claude Console, requests authenticated with a Workload Identity Federation token (a short-lived token used in place of a long-lived key), and Claude Code usage after a member signs in without an API key.

To learn who is behind that row, add `actor` to `group_by[]`. For Workload Identity Federation traffic, the actor is the service account that the token acts as. For Claude Code under a member's Claude Console account, the actor is that member.